A team lead at a logistics firm is about to roll out a tool that searches chat, email and shared files at once, and she wants to know what happens when a search goes badly. The search skill in Anthropic's enterprise-search plugin, kept in the anthropics/knowledge-work-plugins GitHub repository, defines handling for three edge cases. The first is an ambiguous query, where Claude asks one clarifying question before searching. The second is a search with no results, where Claude reports the query and the sources it searched and suggests ways to retry. The third is partial results, where some sources failed: Claude shows what the working sources returned and names the ones it couldn't reach. Each case comes with a response template in the skill's instructions.